A lab manager is checking the quality of answers from her company's search assistant and needs a list of faults to look for. The knowledge-synthesis skill, in the enterprise-search plugin of Anthropic's knowledge-work-plugins repository, supplies one. The skill merges search results from several tools into a single answer, and its anti-patterns are the things Claude is told not to do. Four of them read:

- "Include irrelevant results just because they matched a keyword"
- "Bury the answer under methodology explanation"
- "Omit source attribution"
- "Summarize so aggressively that useful detail is lost"

She can test a sample question about freezer maintenance against each one. An unrelated message that merely contains the word "freezer" should be absent, and the answer should come before any account of the search. Each claim should have a source, and useful detail should survive the summary.